An engineer at an architecture firm is building an internal dashboard with two views. One lists Claude spending for every client job, and the other shows only the jobs a partner selects. Each job has its own Claude project.

Project reporting in the Usage and Cost Analytics API (beta, header `analytics-usage-cost-2026-08-24`) covers both views. For the overview, group by project to get one row for each project:

```
group_by[]=claude_project_id
```

For the partner's view, filter to the named projects:

```
claude_project_ids[]=claude_proj_...
```

The first request supplies IDs for the second, because the `claude_project_id` value in a report row is a valid ID for the filter. If a project has been upgraded, the filter needs a separate `claude_project_ids[]` entry for each of that project's IDs.